`anthropic-version: 2026-10-21` is the version header on HTTP requests to Claude Managed Agents. It travels together with the beta header, `anthropic-beta: managed-agents-2026-04-01`. Calls that create environments, create agents and start sessions all carry this same pair, next to the API key and the content type. As curl flags, the two lines look like this:

```bash
-H "anthropic-version: 2026-10-21"
-H "anthropic-beta: managed-agents-2026-04-01"
```